**My stream parser stops early and never sees the refusal token**

*I'm new to streaming with the Claude API. I log `message_start` and the text, and I thought that a fallback credit token would be announced up front. I never find it.*

It comes at the end of the stream. With the fallback credit beta, which lets a retry on another model redeem a token from a refused request, both `stop_details.fallback_credit_token` and `fallback_has_prefill_claim` are delivered in the final `message_delta` event. Keep reading until that event arrives, then take both values from it.

The outcome object behaves differently: `usage.fallback_credit` arrives in `message_start` and again in the final `message_delta`. If the token is `null` in that last event, the refusal didn't meet the conditions for one.